**Getting `Skill "ship-local" is disabled via skillOverrides` in Claude Code. Fix?**

An entry under `skillOverrides` in your Claude Code settings is switching off `/ship`, the command that opens a pull request and keeps working on it. Find the `ship-local` entry and remove it. The same message can appear with `steward` as the name, which concerns `/steward`, the command for following up on a pull request that is already open; the remedy is identical, so delete that command's `skillOverrides` entry. If the entry turns out to sit in managed settings, ask your administrator to change it.